**First lines of a Go program that runs tools automatically**

Before defining any tool, the documented Go program for Claude's tool runner (a beta SDK helper that handles tool calls, tool results and conversation state) prepares two values: a client and a context.

```go
client := anthropic.NewClient()
ctx := context.Background()
```

The `anthropic` identifier in the first line comes from importing `github.com/anthropics/anthropic-sdk-go/v2`, and `context` is imported alongside it. Tool-building helpers such as `NewBetaToolFromJSONSchema` are kept separately, so a second SDK import is present: `github.com/anthropics/anthropic-sdk-go/v2/toolrunner`.